Durations and token counts fill the logs of a car-repair estimate assistant, and its developer has read them three times. They confirm that calls to the Claude API are slow without explaining how the requests are put together.

Some facts that determine latency are structural and show up in no log. The only place to find them is the application's code, specifically the part that builds requests and the agent loop, and reading it is unbilled. The developer checks what each call sends and whether that content is cached. Suppose the code attaches a long parts catalogue to every call, with today's date placed ahead of it. A long prompt read again on every call points to prompt caching with static content first, since anything dynamic above the cache breakpoint reads cold. That fix remains a proposal until an eval shows quality held and a measurement shows the wait fell.